A systems programming student wonders why moving a program from Zig to Rust takes more than swapping syntax.

Anthropic's July 16, 2026 article on code migrations with Claude Code identifies the gap in Bun's Zig-to-Rust port as manual memory management; C and C++ work the same way as Zig. In Zig, only a comment tells the caller to free the buffer:

```zig
fn readConfig(allocator: std.mem.Allocator) ![]u8 {
    const buf = try allocator.alloc(u8, 1024);
    // ...fill buf...
    return buf; // caller must free this — but only the comment says so
}
```

A caller that forgets `defer allocator.free(buf)` still compiles, and the leak surfaces only at runtime. Rust handles it differently:

```rust
fn read_config() -> Vec<u8> {
let buf = vec![0u8; 1024];
// ...fill buf...
buf // ownership moves to the caller; memory is freed automatically
}
```

Using the value after it has moved or freeing it twice does not compile, and there is no free call to forget because drop is automatic.